**Q: Background session in Claude Code stopped and won't resume: "This session has no saved transcript". How do I restart it?**

Start it fresh, since there is no conversation to resume. Claude Code gives you two ways. From a shell, run `claude respawn` with the session ID shown at the end of the error message:

```bash
claude respawn <id>
```

Alternatively, find the session's row in agent view, where Claude Code lists background sessions, and press `Enter` twice on it. Both start the stopped session fresh. The refusal appears for a session moved to the background with `←` or `/background` that stopped before it ran a turn of its own.